**Q: Why does it matter that Moody's Credit MCP puts everything in one interface?**

The listing for Moody's Credit MCP on the Claude marketplace ties its main stated benefit to this design. It says that bringing structured and unstructured credit inputs together in a single interface "enables faster data-to-insight workflows." Those workflows, it adds, support more rigorous and consistent credit assessment, as well as continuous monitoring of entities, markets and portfolios. These benefits are the listing's own claims. Its examples of unstructured data include company filings, earnings transcripts and news.